`read:ip_allowlist`, `write:ip_allowlist` and `read:org_audit` are the three scopes that give an Enterprise Admin API key access to a Claude Enterprise organization's IP allowlist through the beta Admin API endpoints. The key needs one of them.

| Scope | What it allows |
| --- | --- |
| `read:ip_allowlist` | Read the list |
| `write:ip_allowlist` | Read and replace the list |
| `read:org_audit` | Read the list and other organization data |